**Programs in the Verification Portal**

**Programs** is the area of Anthropic's Verification Portal where the Platform Zero Data Retention terms are accepted. The person who accepts must be an admin of the organization that creates your user profiles. If that organization is on the Claude API, the admin signs in at https://portal.anthropic.com/programs/platform-terms and selects the organization. Amazon Bedrock is an exception: if you use it, start in AWS instead.